**Team conventions inside delegated work**

Data transformations that follow a team's conventions and API documentation with consistent formatting can both be delegated to specialized agents. In Anthropic's illustrative example, the first job goes to a python-developer subagent drawing on a pandas-analysis Skill, and the second to a documentation-writer subagent drawing on a technical-writing skill. This works because, in Claude Code and the Agent SDK, Skills are as accessible to subagents as they are to the main agent. Anthropic confirms the capability in "Skills explained" (March 5, 2026).